**How does my MCP server tell clients that it has skills? Is listing the extension name enough?**

The extension name alone is not enough. A Model Context Protocol (MCP) server that supports Skills MUST declare two things in `server/discover`: the `resources` capability and the `io.modelcontextprotocol/skills` extension. This example uses protocol revision `2026-07-28` or later:

```json
{
  "capabilities": {
    "resources": {},
    "extensions": {
      "io.modelcontextprotocol/skills": {
        "directoryRead": true
      }
    }
  }
}
```

Both `resources` and `extensions` sit under `capabilities`. The skill files themselves are served through `resources/read`. The `directoryRead` setting shown here is optional and signals support for `resources/directory/read`.